CMEK (customer-managed encryption keys) on Claude Enterprise doesn't encrypt account data for users in the organization. Names, email addresses, profile pictures and device names stay under Anthropic's key. Cowork **Global instructions** and the **Instructions for Claude** section of Personal preferences also stay under Anthropic's key. These instructions are set at the account level and shared across all of a user's organizations.